Students left without school guidance on AI will likely turn to AI tools on their own smartphones, where the school has no oversight. That is the risk Anthropic's case study on RileyBot, a K-12 learning assistant built on Claude, sets out as the reason schools need to act. The tools on offer are a further problem in the view of Adam Webster, RileyBot's architect, who said most educational tools are an afterthought, a school version made after a company has built its main product.